**I keep seeing ChatAndBuild mentioned as a Claude customer. It's a big American enterprise, right? And who runs it?**

It's neither big nor American, going by Anthropic's customer case study. That profile lists ChatAndBuild's industry as Software, its company size as Small and its location as Europe. The Anthropic product it uses is the Claude Platform. Christel Buchanan is named as ChatAndBuild's Founder and CEO, and she is the person quoted throughout the case study about why the company picked Claude for its no-code, natural-language app development platform.